Rafael, a QA engineer, needs a mock server reply for the simplest happy path: his client asks for the weather and gets a few readable lines back.

A ready fixture comes from the Model Context Protocol (MCP), version 2026-07-28. This is a successful response to a `tools/call` request, carrying unstructured text:

```json
{
  "jsonrpc": "2.0",
  "id": "call-tool-example",
  "result": {
    "resultType": "complete",
    "content": [
      {
        "type": "text",
        "text": "Current weather in New York:\nTemperature: 72°F\nConditions: Partly cloudy"
      }
    ],
    "isError": false
  }
}
```

The `id` value `"call-tool-example"` matches the `id` of the request being answered, so Rafael's mock should echo whatever `id` his client sent. Inside `result`, `resultType` is `"complete"`, `content` holds one block of type `text` with newline escapes between the lines, and `isError` is false, meaning the call succeeded. No `structuredContent` is present, since that field is optional.